**Q: My planning chats with Claude get long, and I lose track of what we decided. A coworker said the xTiles plugin can turn a chat into a project that records decisions and risks. Is that right?**

Your coworker is right, going by the plugin's listing in the Claude marketplace. The listing says that xTiles can turn any conversation into a "living xTiles project." It names four things that such a project holds: the next move, decisions, risks and open questions. It also describes the project as "always up to date." Among the plugin's listed tools is `xtiles_create_project_from_markdown`, whose name points to building a project from Markdown text. These are the claims of the xTiles listing, which appears under the tagline "Projects that keep Claude in context."